Tomás, a high school teacher, wants to look back at his crypto gains from two years ago and compare them with his income from crypto last year. One figure surprises him, and he suspects a setting in his account is shaping how it was calculated.

His data lives in Summ, which builds crypto tax reports from exchange, wallet and blockchain history. The Summ connector on the Claude marketplace gives an AI assistant direct access to that account. Its listing says a connected user can ask the assistant to check capital gains, income and inventory reports for any tax year, so neither of Tomás's years is out of reach. The listing also says the user can review their tax settings and see how they affect a calculation, which is how Tomás can test his suspicion about the surprising figure.